Mei teaches an evening programming class and wants a short checklist she can write on the whiteboard so every student can call Claude from code by the end of the session.

Getting an Anthropic API key in the Claude Console takes four steps, in this order:

1. Sign in to the Claude Console, or create an account if you don't have one.
2. Open the Billing page and check your credit, adding some if there is none.
3. Open the API keys page, click Create key, and fill in the dialog.
4. Copy the key.

Mei adds two warnings under the list. A key made without credit exists, but its requests fail until credit is added. The full key is displayed only once, and a lost key has to be replaced with a new one.